Nadia teaches a workshop on building agents in Python. Each exercise creates a session and an environment, and she wants a final notebook cell that tidies up once the agent has finished.

For Claude Managed Agents, which uses the beta header `managed-agents-2026-04-01`, the cleanup has three steps. The code first waits for the session to reach idle status. It then archives the session, and after that the environment. With `client` as the `anthropic.Anthropic()` client, and `session` and `env` as the objects created earlier in the exercise, the Python SDK calls are:

```python
BETAS = ["managed-agents-2026-04-01"]

# Run these once the session has reached idle status.
client.beta.sessions.archive(session.id, betas=BETAS)
client.beta.environments.archive(env.id, betas=BETAS)
```

Both calls take the resource's ID as the first argument and the same `betas` list. Nadia places the cell last, after the steps that read events and usage.